**Control envelopes in MCP Events webhooks**

A control envelope is a non-event message that a Model Context Protocol (MCP) server POSTs to a webhook callback URL under the Events extension (SEP-3415, created 2026-10-05, status Final). It travels to the same URL as ordinary events. Its body has a top-level `type` field, which takes the place of the `eventId` and `data` fields found in an event. Three types are defined: `gap`, `terminated` and `verification`. Any body that lacks a top-level `type` is an `EventOccurrence`, the record of something that happened upstream.

```json
{"type":"gap","cursor":"<fresh>"}
```